**The `[1m]` suffix on a pinned Opus 4.6 or Sonnet 4.6 ID in Claude Code**

The `[1m]` suffix, appended to a pinned model ID, gives Opus 4.6 or Sonnet 4.6 a 1M-token context window in Claude Code. Without it, those two versions fall under the 200K default that applies to any matched model lacking a native 1M window. Models that do have a native 1M window, such as Opus 4.8 and Sonnet 5, get 1M by default once Claude Code matches the ID to them.

```bash
export ANTHROPIC_DEFAULT_OPUS_MODEL='claude-opus-4-6[1m]'
```